# Decision guide: `load_test_mode` or a real-provider pilot?

The Claude apps gateway (Claude Code v2.1.282 or later on the server) offers `load_test_mode`, a `gateway.yaml` block under which provider requests are built, signed, and then discarded, with canned filler text streamed back in place of a model's answer. Match your question to the right test.

| Question | Use |
| - | - |
| Do the gateway, Postgres, and everything in front of the gateway hold up under load? | `load_test_mode` |
| How does the gateway behave with many distinct developers? | `load_test_mode` with the `x-load-test-user` header |
| What do the provider's limits, speed, and network path add? | Real provider |
| How long do requests wait at a replica's limit on concurrent upstream requests? | Real provider |
| Is my replica count right? | Estimate in the mode, then confirm with a small pilot against the real provider |

**Many developers from one token.** The header holds a whole number of at most seven digits. The gateway treats each number as its own developer and borrows the email and groups from the token's owner.

**The concurrency limit.** The wait isn't reproduced, but a replica with more requests open than its limit still logs the `client requests are open` warning. That marks where production requests would begin to wait.

**CPU figures.** Per-request CPU on a replica is only an estimate and comes out below production, since no model request leaves the gateway and production also encrypts its provider traffic. Before v2.1.283 it reads much lower.

**Where never to use it.** A gateway serving developers must not run this mode: nobody would reach a model. Its signs are the `load_test_mode is on` warning at boot and `load_test: true` on `inference` audit events.